**Is the v0 plugin in the Claude marketplace an official Vercel thing, or a community wrapper?**

It is Vercel's own. The Claude marketplace lists it under the short name "v0" and describes v0 MCP as "Vercel's official MCP server for its AI app builder." That app builder is v0 itself, so the server is Vercel's way of exposing its own product as a set of tools. The entry carries the tagline "Build Full-Stack Web Apps with AI" and an "Add to Claude" link. If you are looking for it in the marketplace, the name shown at the top of the listing is just "v0", and the phrase "v0 MCP" appears in the description underneath.